**Someone told me mounted archives get auto-expanded in Claude Managed Agents and that non-text files are off limits. True?**

Both claims miss how it works. In Claude Managed Agents (beta), archives such as `.zip` and `.tar.gz` are supported, and the extraction is something the agent can do itself using bash in the session's sandbox. Binary files are supported too: the agent can process them with appropriate tools.

Take a bundle mounted with a `mount_path` of `/logs.tar.gz`. It sits at `/mnt/session/uploads/logs.tar.gz` as a read-only copy, and you can ask the agent to unpack it to a new path and work from there. Results written to `/mnt/session/outputs/` become available through the Files API, scoped to the session. On Amazon Bedrock, sessions get files without the Files API.